Fetching one organization's evaluated security controls from a shell takes a URL on `api.anthropic.com` and two headers. One header carries a Compliance Access Key, and the other states the API version. This cURL example reads organization `91012d09-e48b-438e-a489-1bebfd8fa6f9` through the Security posture results endpoint, which belongs to the Compliance API on Claude Platform:

```bash
curl --fail-with-body -sS \
  "https://api.anthropic.com/v1/compliance/organizations/91012d09-e48b-438e-a489-1bebfd8fa6f9/security_posture" \
  -H "x-api-key: $ANTHROPIC_COMPLIANCE_ACCESS_KEY" \
  -H "anthropic-version: 2026-10-21"
```